Claude Haiku 4.5 is the model that Anthropic's Claude Customer Support Agent quickstart starts with, because its ID is passed as the initial state value:

```typescript
useState("claude-haiku-4-5-20251001")
```

Switching to another model in the interface happens through a dropdown component. A choice made there updates the piece of state that tracks the current model, a variable named `selectedModel` whose setter is `setSelectedModel`.